**Q: We use Claude Platform on AWS. What permissions does our IAM role need for the Safety Cases API, and can I give them to each workspace's team?**

The IAM principal making the calls needs two sets of actions: the IAM actions for Safety Cases, and the two AWS STS actions required of every caller. The Compliance API must also be turned on, because the Safety Cases API is part of it. The API is in beta on Claude Platform on AWS and lets your tools list, read, and respond to Safety Cases from Anthropic.

Be careful about handing the actions to each team. The Safety Case actions cover every workspace, so a team's principal that holds them isn't confined to that team's workspace. Keep the set of principals small.